The `pre-meeting` skill in the Claude for Financial Advisors plugin tells Claude what to do when two systems it has pulled from disagree on a material fact: stop and raise it with the advisor as a blocking question before the brief is finalized, rather than presenting both values. When the disagreement is by orders of magnitude for the same household, the Magnitude-Conflict Convention applies. Claude names the conflict and excludes the outlier's figures from every table and total instead of quoting them as evidence.